# The Anthropic Terraform Provider: An Introduction

The Anthropic Terraform provider, kept in the GitHub repository `anthropics/terraform-provider-anthropic`, lets a team manage Anthropic resources as code. It covers two groups of resources. The first group belongs to an Anthropic organization and includes workspaces and service accounts. The second group belongs to Claude Managed Agents and includes agents, environments, and vaults.

## Release status

The provider is in public beta. Anthropic describes it as beta pre-release software, provided under the user's agreement with Anthropic, such as the Commercial Terms of Service, and under the Beta Services section of the Service Specific Terms. Anthropic warns that continued development may bring breaking changes that require updates to a configuration. Suggestions, bug reports, feature requests, and general thoughts go to Anthropic as GitHub issues on the repository.

## Declaring the provider

A configuration names the provider in its `required_providers` block:

```terraform
terraform {
  required_providers {
    anthropic = {
      source = "anthropics/anthropic"
    }
  }
}
```

Terraform 1.0 or later is required. Setting write-only secrets, which are values that Terraform never stores in state, needs Terraform 1.11 or later.

## Why the source address matters

The value of `source` tells Terraform which provider to install, and `anthropics/anthropic` is the only official address for this one. The reason for caring about the exact string is access. A provider runs with access to the user's Anthropic credentials, so a provider installed from any other address could read them.